Rui builds an invoice importer for a small accounting practice. He asks Claude for fields in a fixed layout, then cleans up the reply with regular expressions that break whenever the wording shifts. The feature to look at is structured outputs, where the request specifies a format for the response. The Anthropic C# SDK added support for the structured outputs beta in version 10.0.1 (2025-11-18), so on that version it was a beta feature, and 12.0.0 (2025-12-10) listed the beta again. Version 12.3.0 (2026-01-29) later added support for Structured Outputs in the Messages API and moved the message format to `output_config` rather than `output_format`. Rui needs at least 10.0.1 for the beta, and on 12.3.0 or later he should send the format in `output_config`.